A sanity check in a paper mill's training importer rejects any Claude course record that looks too old, on the theory that nobody could have signed up before the staff began using the current course site. It has quarantined several legitimate rows.

The early dates can be correct. Claude Academy had a predecessor: Skilljar, the former course site. In an enrollment returned by the Admin API call `GET /v1/organizations/academy/enrollments`, `created_at` is the time the member first enrolled, and an enrollment that came from Skilljar has the date from there.

The importer should therefore accept `created_at` as given, in UTC, and drop the check. Sorting is affected as well: with the default `order_by=created_at`, a course brought over from Skilljar sorts by its Skilljar date and not by the day it arrived.